Gareth's map-rendering service lets Claude run shell commands, and one job fails with a reason that his error handler has never seen. He had copied the handler from the part of his code that deals with `code_execution_tool_result_error`, which has four codes. Shell runs have five. In the beta Claude Messages API, a failed `bash_code_execution` server tool call is represented by a `bash_code_execution_tool_result` block whose `content` is a `bash_code_execution_tool_result_error`. Its `error_code` is `invalid_tool_input`, `unavailable`, `too_many_requests`, `execution_time_exceeded` or `output_file_too_large`. The last value is the one that his copied list lacked.

```json
{
  "type": "bash_code_execution_tool_result",
  "tool_use_id": "srvtoolu_abc123",
  "content": {
    "type": "bash_code_execution_tool_result_error",
    "error_code": "output_file_too_large"
  }
}
```

Adding a branch for `output_file_too_large` makes Gareth's handler cover every code that the bash error form defines.